**I'm building an internal form that registers Anthropic organization webhooks. What should it validate before submitting?**

Check two fields before you send the create request to the Admin API under `/v1/organizations/webhooks` (organization webhooks are in beta on the Claude API).

For `url`, require HTTPS on port 443 and a public domain name. An IP address isn't allowed, and neither is another port. `https://example.com/anthropic-webhooks` fits. Also compare the value with your organization's existing endpoints, because two enabled organization webhook endpoints in one organization can't share a URL.

For `enabled_events`, the array of event types the endpoint receives, require at least one entry, such as `external_storage.failed`.

The `name` and `description` fields are optional, so the form can leave them blank.